A chemistry teacher generates a lab worksheet with two procedures. The first has three steps, and the second procedure begins at step 4 when it should begin at step 1.

The cause is a shared list name. In the `docx` JavaScript library, each numbering `reference` creates an independent numbered list. Reusing the same reference continues the count (1, 2, 3, then 4, 5, 6), while a different reference restarts at 1. The docx skill tutorial `docx-js.md`, in the resume-generator demo of anthropics/claude-agent-sdk-demos, calls this a critical rule and says to use a unique reference name for each separate numbered section.

The teacher defines two entries in the `numbering` config, such as `"first-numbered-list"` and `"second-numbered-list"`, both with `LevelFormat.DECIMAL` and `text: "%1."`, and points the second procedure at the new one:

```javascript
new Paragraph({ numbering: { reference: "second-numbered-list", level: 0 },
  children: [new TextRun("Starts at 1 again (because different reference)")] })
```